**Pull request description: limit the GitHub Assistant to three issue tools**

*What changes.* Our Claude Managed Agents (beta) agent connects to GitHub's Model Context Protocol (MCP) server. Until now its `mcp_toolset` entry was the minimal `{"type": "mcp_toolset", "mcp_server_name": "github"}`, and with no further settings every tool that the server exposes is enabled. The assistant only reads issues and comments on them, so this change switches tools off by default and names the three it uses.

```python
agent = client.beta.agents.create(
    name="GitHub Assistant",
    model="claude-opus-5-6",
    mcp_servers=[
        {
            "type": "url",
            "name": "github",
            "url": "https://api.githubcopilot.com/mcp/",
        },
    ],
    tools=[
        {"type": "agent_toolset_20260401"},
        {
            "type": "mcp_toolset",
            "mcp_server_name": "github",
            "default_config": {"enabled": False},
            "configs": [
                {"name": "get_issue", "enabled": True},
                {"name": "list_issues", "enabled": True},
                {"name": "add_issue_comment", "enabled": True},
            ],
        },
    ],
)
```

*Why an allowlist.* The server offers many tools and we need few. With `default_config.enabled` set to false, any tool that the server operator adds later also stays off until one of us reviews it and adds a line.

*What stays the same.* The Python SDK call still includes the built-in `agent_toolset_20260401` next to the MCP toolset. The permission policy is untouched, so the default `always_ask` applies and a user approves each MCP tool call. We run on the Claude API; on Amazon Bedrock the default policy is different.

*Note for reviewers.* The `configs` entries have no `type` field on purpose. Entries in the built-in agent toolset take one, but MCP tool entries accept only `name`, `enabled` and `permission_policy`. The web settings available on `web_search` and `web_fetch` have no effect on MCP tools, so none were added. A later change can set `permission_policy` if we want different approval behavior.